An HR systems engineer at a retail chain wants new hires placed on their store's Zoom team automatically and leavers taken off. He also wants to see who runs each team and remove managers who have moved on.

These are membership and admin operations on Zoom groups. The granular OAuth scopes reference in the partner-built Zoom plugin (anthropics/knowledge-work-plugins) lists the scopes, meaning the OAuth permission strings per endpoint, and each of the following takes an `:admin` or `:master` suffix:

```
Add group members       group:write:member
List group members      group:read:list_members
Update a group member   group:update:member
Delete a group member   group:delete:member
List group admins       group:read:administrator
Delete a group admin    group:delete:administrator
```

A complete string looks like `group:write:member:admin`. The naming differs between the two listings: members are listed with `list_members`, whereas admins are listed with plain `administrator`.